# Comparing the Three Skills in the S&P Global Plugin

The S&P Global Plugin, found in Anthropic's `anthropics/financial-services` repository, contains three pre-built skills. All three draw on S&P Capital IQ, and the plugin's README marks each as requiring an S&P Global LLM-ready API subscription. They differ in what they produce and in the question they answer.

| Skill | What it produces | S&P Capital IQ input | Example prompt in the README |
|---|---|---|---|
| Tearsheets | A formatted company tearsheet of one to two pages, as a Word document | Live data | "Generate a business development tearsheet for Palantir." |
| Industry Transaction Summaries | A summary of recent M&A and deal activity | Transaction data | "Summarize recent transactions in the data infrastructure space" |
| Earnings Previews | A structured preview of an upcoming earnings report | All of the preview's content | "Give me an earnings preview for Salesforce." |

**Scope.** A tearsheet is a short document about one company. A transaction summary can cover either a whole sector or a specific company. An earnings preview looks ahead to a report that has not yet come out.

**Content.** The earnings preview includes consensus estimates, recent guidance, analyst sentiment and key things to watch. The transaction summary concentrates on recent mergers, acquisitions and deals, and the README calls it useful for market mapping, pitch preparation and competitive intelligence.

**File format.** Tearsheets is the only skill of the three for which the README names a file format, the Word document.